A research lab's archiving program walks through every document uploaded to Claude Platform, one batch at a time. Amara wrote its loop to check `HasMore` and pass the previous batch's `LastID` as `AfterID`. After she updated the Anthropic Go SDK, those fields were no longer there.

Version 1.68.0 (2026-08-27) changed pagination in the beta Files service. `client.Beta.Files.List()` switched to a cursor page, and `BetaFileListParams` switched parameters:

```text
before: pagination.Page[BetaFileMetadata]        Data, HasMore, FirstID, LastID
after:  pagination.PageCursor[BetaFileMetadata]  Data, NextPage

BetaFileListParams before: BeforeID, AfterID
BetaFileListParams after:  Page, IDs
```

Amara still reads each batch from `Data`, but her loop has to be rebuilt around `NextPage` on the result and `Page` on the parameters. Code that uses `ListAutoPaging()` was affected as well: its return type became `pagination.PageCursorAutoPager[BetaFileMetadata]`, so any variable or function that names the type needs the new one.